**Besides the multi-quarter trend charts, what else does the earnings-reviewer plugin chart, and what's optional?**

The earnings-analysis skill in Anthropic's financial-services repository requires four more. Revenue by segment/geography is a stacked bar or table comparing the current quarter year over year, with growth rates by segment. The beat/miss summary is a waterfall or table of what drove the variance from estimates. An estimate revision bar chart sets old fiscal-year estimates against new ones. The valuation chart uses P/E or EV/EBITDA and shows the historical range, the current multiple and the fair value multiple.

If space allows, optional charts are a peer comparison (if peers have reported), guidance versus Street estimates, cash flow metrics, and balance sheet highlights when they are notable.